Omar builds a dashboard for a publishing house that should flag which stored notes changed overnight. He would prefer not to pull the full text of every note, and he notices that some responses come back with no text at all.

For a memory, the text document in a memory store that the Anthropic Terraform provider models as `anthropic_beta_bedrock_memory`, `content` is `null` when the response uses `view=basic`. That empty field is expected. Two read-only attributes are always set regardless of `view`: `content_size_bytes`, the size of the content in UTF-8 bytes, and `content_sha256`, the SHA-256 digest of those bytes. They let you detect changes without fetching the content. Omar records both values for each note and compares them with the next day's values to find the notes that changed.